"Room-Specific vs Global State" is a pattern in the Zoom plugin's breakout room guide for storing a Zoom App's data under two kinds of key. Room-specific state, such as room discussion notes, uses `room:${meetingUUID}`, where `meetingUUID` is unique to each room. Global state, such as a meeting agenda visible in all rooms, uses `meeting:${parentUUID}`, where `parentUUID` identifies the original meeting.

```javascript
const { meetingUUID } = await zoomSdk.getMeetingUUID();
const context = await zoomSdk.getMeetingContext();
const parentUUID = context.parentUUID || meetingUUID;

const roomState = await loadState(`room:${meetingUUID}`);
const globalState = await loadState(`meeting:${parentUUID}`);
```